**What values can a plugin's install preference take, and what's the field called in Go?**

*Writing a Go tool for Claude Enterprise plugin access. I also want to know whether re-sending the same value does anything.*

The Plugins API accepts four values: `required`, `auto_install`, `available` and `not_available`. The field is `installation_preference`, spelled `InstallationPreference` in Go and C# and `installationPreference` in Java and PHP. It is mandatory, and it is the only field in the request body.

Send it to `POST /v1/organizations/plugins/{plugin_id}/installation_settings/{target}` for an organization-owned plugin. That call creates the target's setting or changes its current value, then returns the setting. Setting the value that the target already holds changes nothing. Use an Enterprise Admin API key with the `write:plugins` scope.